**Briefing: restricted data in supplier quote packages**

**Subject.** The `supplier-quote-request` skill in the Claude for Manufacturing plugin assembles packages for requesting supplier quotes. Restricted data is the second of its two hard stops, which are conditions that block the work.

**The rule.** ITAR, EAR, export-controlled or otherwise restricted technical data must not be assembled into an outbound package without an explicit gate.

**When it applies.** The stop comes before assembly rather than before sending. The skill's reasoning is that the control has already been weakened once restricted geometry has been collated into a package that sits one click from an email. Its instruction is to "Stop at the point of gathering."

**Signs to look for.** The skill lists four:

- The drawing carries an ITAR or EAR marking in its title block or border.
- A document header contains a distribution statement or the words "export controlled".
- The customer program is known to be defence, space or controlled, a fact captured in `## Plant context` during `onboarding`, the plugin's setup skill.
- The supplier is not on the plant's cleared list for that program.

**What Claude is told to report.** The finding is reported as blocking. The report names what was found and where, and it states the specific question that needs an answer. Usually that question is whether the candidate supplier holds the required registration and whether an export authorization covers the disclosure.

**What Claude is told not to do.** The skill says "Do not assess eligibility." Whether a particular supplier may receive controlled technical data is a compliance determination, and it has a named owner at the plant. The skill's part is to notice the condition, stop, and route the question to that owner.